**Q: Am I right that a Claude Managed Agents session can try a different system prompt without touching the saved agent?**

A: Yes, through per-session overrides. A session's `agent` value takes three forms. A plain string uses the agent's latest version. This object pins a specific version:

```
{"type":"agent","id":…,"version":N}
```

This one allows overrides:

```
{"type":"agent_with_overrides","id":…}
```

To the third form you add any of `model`, `system`, `tools`, `mcp_servers` or `skills`. Each field passed replaces the agent's value in full for that session, so an overriding `tools` list stands in for the agent's entire list. The agent itself and its version stay unchanged.